A team that has used Claude since January but switches on the Compliance API in June will not find its January-to-May activity in the Activity Feed. Recording is not retroactive, and the earlier months are never filled in. If entries from that period do appear, the explanation is enrollment in Access Transparency, whose events are captured whether or not the API is on. From the point of recording, the feed keeps activities for a retention period of 6 years.